**Enterprise Admin API key in Claude Tag audits**

An Enterprise Admin API key authenticates a settings audit with the Claude Tag API, which is in beta and available to Claude Enterprise organizations only. The SDK examples expect the key in the `ANTHROPIC_API_KEY` environment variable, so the Python client is created with no arguments:

```python
client = anthropic.Anthropic()
```

For auditing, the key needs a single scope, `read:claude_tag`, and nothing beyond it.